**Q: App Attest is iPhone-only, isn't it? I have a Mac desktop app, and I'd also like to know how much of the Claude API it opens up.**

It covers Macs too. App Attest is the Claude API authentication method for an iOS or macOS app, and it lets the app call Claude straight from the device. Your app receives a short-lived access token, so there is no key to create, copy, or rotate.

Check its reach before you design around it: App Attest reaches Messages and token counting, in one workspace of your Claude Console organization. Sending messages to Claude and counting tokens from your Mac app both fall inside that scope. You register the app as part of setting up App Attest.